Back from two weeks of leave, data analyst Yusuf cannot remember which branch he was on, what he left uncommitted or whether he is behind the remote.

The `/git-status` example slash command for Claude Code, found in the plugin-dev plugin's command-development skill (anthropics/claude-plugins-official), gathers all of that in one step. It uses inline bash, an exclamation mark followed by a command in backticks, with Bash scoped to Git. The file `.claude/commands/git-status.md` reads:

```markdown
---
description: Summarize Git repository status
allowed-tools: Bash(git:*)
---

Repository Status Summary:

**Current Branch:** !`git branch --show-current`

**Status:** !`git status --short`

**Recent Commits:** !`git log --oneline -5`

**Remote Status:** !`git fetch && git status -sb`

Provide:
- Summary of changes
- Suggested next actions
- Any warnings or issues
```

The command needs no arguments, so Yusuf types `/git-status`. The closing list asks Claude to turn the four results into a summary, next actions and warnings.